A browser-based trivia game logs players in with their Claude account and never asks to renew sessions in the background. At logout it revokes the player's access token, and an alert fires because `revoked_connection_ids` in the response is empty. The developer suspects that the logout call failed.

An empty value is expected here. In signing in with Claude, a Beta Service, a sign-in connection between a person and an app is made only when the sign-in includes the `offline_access` scope. The game doesn't request that scope, so there is no connection to end.

Sending such a sign-in's access token as `token` in a revocation request ends only that token, and `revoked_connection_ids` comes back empty. The game should stop treating the empty field as a failure for sign-ins without `offline_access`.